`Bundles.Get` and `Bundles.Update`, under `client.Beta.Organization.ClaudeTag` in the Anthropic Go SDK, act on one ClaudeTag bundle identified by the string `bundleID`. Both are beta methods. `Get` calls GET /v1/organizations/claude_tag/bundles/{bundle_id}, and `Update` calls POST on that same path. The return type for each is `*anthropic.BetaClaudeTagBundle`, paired with an error.

```go
client.Beta.Organization.ClaudeTag.Bundles.Get(ctx context.Context, bundleID string, query anthropic.BetaOrganizationClaudeTagBundleGetParams) (*anthropic.BetaClaudeTagBundle, error)

client.Beta.Organization.ClaudeTag.Bundles.Update(ctx context.Context, bundleID string, params anthropic.BetaOrganizationClaudeTagBundleUpdateParams) (*anthropic.BetaClaudeTagBundle, error)
```